**I'm at a small shop and we've never set up any kind of design system. Can I still get Claude Slides to match our branding?**

Yes. Without a design system, attach an existing deck or a brand file to the conversation and ask Claude to match its look. Claude Slides uses that attachment as the visual reference for the deck you're asking for. If you expect to make decks regularly, it is worth setting up a design system in Claude, which holds your brand's fonts and colors. Once one is in place, every future deck starts on brand.